**How to add thinking and effort to an eval CLI that only exposes `--model`**

Most third-party eval CLIs let you swap the model but not `thinking` or `effort`. The sweep guide in the eval-audit-and-sweep Claude Code skill, from Anthropic's "Picking the Right Model" workshop, suggests a light patch.

1. **Find the LLM call.** Grep the harness for `litellm`, `anthropic`, `client.messages` or `completion(` to locate the one place it calls the model.

2. **Read the extra parameters from environment variables.** Add a few lines that merge them into the call kwargs. The sweep runner then sets the variables for each cell (each model-and-settings combination). The guide prefers env vars to new CLI flags because they require no changes to the argparser.

3. **Patch the agent side only.** Judge and user-simulator calls should be unaffected.

4. **Keep the two knobs separate.** The guide treats them as independent and crosses them fully. Effort signals how proactively the model explores, gathers context and invests in thoroughness, with thinking on or off. The thinking setting toggles the extended-thinking block. The native shapes are:

```
thinking: {"type": "adaptive"}
output_config: {"effort": ...}
```

5. **Avoid LiteLLM's generic `reasoning_effort` kwarg.** According to the guide, it maps to the legacy `thinking.type.enabled` form, which Opus 4.7 rejects, and it mislabels cells on older models. Because this parameter surface has moved between releases, the guide says it is usually worth re-checking the extended-thinking and effort docs before patching.

6. **Prove that the patch works.** Run two or three tasks with the knob on and again with it off, then compare output-token counts or latency. Do this before launching the full grid. If nothing differs, the parameter is probably being dropped somewhere in the call chain.